**Adding a bucket line to a morning report**

Every morning a Python job at a bakery-supply wholesaler posts a summary of its systems to the team chat. Hana wants one more line showing the state of the cloud bucket connected to the company's Claude ordering assistant.

The bucket is customer-owned storage for Enterprise Frontier Safeguards (EFS, in beta). The Admin API exposes Anthropic's record of it as an External Storage, which the Python SDK retrieves by ID:

```python
client = anthropic.Anthropic()

storage = client.beta.organization.external_storage.retrieve(
    "estrg_01SDCCSbTxrXDpWc1phhtcfK"
)

print(f"status: {storage.status.type}")
```

When the type is `available` or `active`, `status.healthy` says whether the bucket passed its latest check, and the Claude Console shows `false` as **Failed last check**. A `true` can persist after the bucket stops working, so Hana's report should also note whether new objects appeared under `slab/`.